# Help desk entries: Claude Desktop sign-in after a policy change

These tickets tend to follow a change to the Claude Desktop policy, the configuration that IT deploys to manage the app.

**"Nobody in our organization can use Claude Desktop."** Check the `forceLoginOrgUUID` value in the policy, which restricts sign-in by claude.ai organization. When it holds an ID other than your organization's, only people who also belong to an organization with that ID can use the app. Deploy the right ID, then have users restart Claude Desktop.

**"The configuration from the Enterprise Admin Console stopped applying."** Claude Desktop versions earlier than v2.37337.0 ignore it once `forceLoginOrgUUID` is set. Computers that get their configuration this way should be on v2.37337.0 or later before the key is deployed.

**"My Amazon Bedrock setup is being ignored."** From the launch after `forceLoginOrgUUID` is deployed, the app disregards any third-party inference configuration that a person entered for themselves. This covers Google Cloud's Agent Platform, Microsoft Foundry and LLM gateways too. IT restores access by deploying a configuration in the same policy.

**"My earlier sessions are missing from the Code tab."** If the app was moved to a third-party (3P) deployment with Claude Console sign-in, this is expected. Starting at the next launch, people sign in with Console, can't switch to a claude.ai account, and don't see sessions begun with one.

**"Someone signed in to a personal Console organization."** A 3P deployment allows any Console organization, even with Claude Code's `forceLoginOrgUUID` set. Keeping the device on its managed profile limits the choice.